Hana runs an operations console built on the TypeScript Agent SDK. An operator queued three instructions, noticed a wrong server name in all of them and pressed Stop, but the interrupt receipt showed the instructions as still waiting. Hana wants Stop to discard them too.

The capability she needs is `interrupt_cancel_queued_v1`. When it appears in the `capabilities` array of `SDKSystemMessage`, the initialization message, the `interrupt` control request honors `cancel_queued: true`. Messages that the `SDKControlInterruptResponse` receipt would otherwise list under `still_queued` are cancelled, and the receipt lists them under `cancelled` instead.

```typescript
if (message.type === "system" && message.subtype === "init") {
  const canCancelQueued =
    message.capabilities?.includes("interrupt_cancel_queued_v1") ?? false;
}
```

Hana can offer a "Stop and clear queue" action only when that check passes. The capability requires Claude Code v2.1.219 or later.